Two engineers on a real estate listings agent are dividing up security work. One writes the application code and the other runs infrastructure, and neither knows which protections come with the library.

With the browser toolset in the Anthropic Python and TypeScript SDKs (beta), the six safety steps split evenly. The SDK applies three of them through the policies and the callable you pass: the URL policy, confinement of uploads and downloads, and `confirm` gating of consequential actions. The application engineer supplies those, and the SDK runs them.

The other three belong to your driver (the code operating the browser) and your deployment. They are intercepting requests, enforcing egress policy on the container, and isolating the browser host in a dedicated container or VM per session. Passing `url_policy` (`urlPolicy` in TypeScript) therefore leaves those three still to be built by the team.